**Zoom Video SDK, Windows: which callbacks for video and audio status changes?**

The callback interface `IZoomVideoSDKDelegate` has two of each, according to the Windows API reference in the partner-built Zoom plugin of Anthropic's knowledge-work-plugins repository. Video changes come through `onUserVideoStatusChanged` and `onSpotlightVideoChanged`, and both take an `IZoomVideoSDKVideoHelper*` followed by a list of users. Audio changes come through `onUserAudioStatusChanged` and `onUserActiveAudioChanged`, which take an `IZoomVideoSDKAudioHelper*` and a list of users. In all four, the list has the type `IVideoSDKVector<IZoomVideoSDKUser*>*`.

```cpp
virtual void onUserVideoStatusChanged(IZoomVideoSDKVideoHelper* pVideoHelper,
                                     IVideoSDKVector<IZoomVideoSDKUser*>* userList) = 0;
virtual void onSpotlightVideoChanged(IZoomVideoSDKVideoHelper* pVideoHelper,
                                    IVideoSDKVector<IZoomVideoSDKUser*>* userList) = 0;
virtual void onUserAudioStatusChanged(IZoomVideoSDKAudioHelper* pAudioHelper,
                                     IVideoSDKVector<IZoomVideoSDKUser*>* userList) = 0;
virtual void onUserActiveAudioChanged(IZoomVideoSDKAudioHelper* pAudioHelper,
                                     IVideoSDKVector<IZoomVideoSDKUser*>* list) = 0;
```